Cutting an executor model's effort can make it stop asking its advisor for help. Anthropic saw this on SWE-bench Pro with earlier models: consultations fell from most tasks to few, and the pairing ended up below the executor running alone at default effort. Putting the effort back is the remedy in that case. If consultations are rare, try a system prompt requesting them and measure once more, though the suggested one did not clearly change Claude Sonnet 5.5's results on 20 SWE-bench Pro problems. Both steps target the consult rate of the beta Claude advisor tool.